An education startup routes tutoring jobs to different Claude models: one grades short quizzes, another builds full lesson plans through many tool calls. Before giving each job a token allowance that the model can pace itself against, the lead engineer checks which models accept one.

That allowance is a task budget, a beta feature of Claude Platform that needs the header `task-budgets-2026-03-13`. It gives Claude an advisory token total for a whole agentic loop. The supported models are:

- `claude-fable-5-2`, `claude-fable-5-1`, `claude-fable-5`
- `claude-mythos-5-2`, `claude-mythos-5-1`, `claude-mythos-5`, `claude-mythos-preview`
- `claude-opus-5-6`, `claude-opus-5-5`, `claude-opus-5`, `claude-opus-4-8`, `claude-opus-4-7`
- `claude-sonnet-5-6`, `claude-sonnet-5-5`
- `claude-haiku-5-5`

The engineer can compare the router's model IDs against this list. A quiz grader on `claude-haiku-5-5` and a lesson planner on `claude-opus-5-6` both qualify, so either request can carry `task_budget` inside `output_config`.